**Q: Am I right that "least privilege" just means giving each account only the access its task needs?**

That's correct. In Anthropic's guide on Zero Trust for AI agents, least privilege means granting only the minimum access necessary for a specific task. The guide's example is a database administrator, who has no need for access to the email server. The purpose is containment: when an organization constrains what each identity can reach, it contains the blast radius of any single compromise, meaning how far the damage from that compromise can spread. Least privilege is one of the three defining Zero Trust principles, together with "never trust and always verify" and "assume breach."